**My team lead asked me to shortlist a small, a mid-size and a big Claude model for our support bot. We're on the Azure-hosted side of Microsoft Foundry, and she wants the model to reason only when a ticket is hard. What can I pick from?**

You want adaptive thinking, where Claude decides per request whether reasoning is worthwhile and how long to spend on it. On Microsoft Foundry (hosted on Azure), the Messages API makes it available for exactly seven models. One is a Haiku model, Claude Haiku 5.5. Three are Sonnet models: Claude Sonnet 5, Claude Sonnet 5.5 and Claude Sonnet 5.6. The remaining three are Opus models: Claude Opus 4.8, Claude Opus 5 and Claude Opus 5.5.

Write the bot to accept responses both with and without thinking blocks, since either can come back.